The tres-report-advisor skill in the TRES Finance plugin for Claude Code says auditors typically want four TRES Finance reports: (1) Asset Roll Forward for quantity movement, (2) Cost Basis Roll Forward for cost basis movement, (3) Ledger Reconciliation for the full reconciliation package, and (4) Organization Wallets for the wallet registry. Organization Wallets is the wallet/account inventory, with API type `INTERNAL_ACCOUNTS`. The skill has Claude recommend whichever combination of these fits the auditor's specific ask.